**Managed `extraKnownMarketplaces` in Claude Code**

The managed `extraKnownMarketplaces` setting declares plugin marketplaces, and Claude Code 2.1.321 (November 9, 2026) tightened it in three ways. A declared name can't be added from another source, an entry from elsewhere is hidden, and plugins that the declared marketplace lists are reinstalled from it. On a take-over from an undeclared source, saved data is set aside for `cleanupPeriodDays`, while options and secrets are set aside until this command is run:

```
claude plugin restore-set-aside
```